**Keeping round-one answers when a different MCP server instance gets round two**

The next retry of a tool call may reach a server instance that never saw the user's earlier reply. In the Azure DevOps example of Model Context Protocol SEP-2322 (created 2026-02-03, preserved as the design accepted at Final status), the client's third call answers only the latest question, `duplicate_of`, in `inputResponses` and does not repeat the "Duplicate" resolution there. That earlier answer survives because the server encoded it into a string, sent it with its second question and received it back unchanged. The field for this string is `requestState`.

```json
"requestState": "eyJyZXNvbHV0aW9uIjoiRHVwbGljYXRlIn0..."
```